Priya, a second-year psychology student, kept editing cells in a spreadsheet to see how a trend line changed. Each test meant retyping a number, looking back at the chart and trying to remember what the line looked like a moment earlier. She wanted to move the data by hand.

A chat on Claude.ai can give her that. Claude can build an interactive blank canvas right in the conversation, in this case an empty scatter plot. Priya clicks to place points, drags any one of them, and watches the fitted line respond. To get it, she tells Claude that she is learning linear regression and wants something where she can mess with the data points herself and watch what happens to the line. Since the canvas starts empty, the data set is one that she builds from scratch.